Halfway through planning a quiz app for his history class, Mr. Okafor worries about working blind. He expects to change his mind often about how the question screen should look, and he wants to see each change as he goes instead of waiting until the whole app is finished.

The Exotool plugin, listed in the Claude plugin marketplace, addresses this with a live preview. When an app is being built with Exotool, every save updates that preview. The plugin builds Progressive Web Apps (PWAs) from a user's description: Claude designs the screens, logic and stored data in the user's Exotool account, and Exotool compiles them into device-side and server-side code.

For Mr. Okafor, this means he can describe a change to the question screen and, once it is saved, check the live preview to see the updated app.